`group_by[]=model`, combined with `bucket_width=1d`, turns Claude Platform's legacy usage report into daily usage per model. With `starting_at` and `ending_at` a week apart, the cURL request below covers seven days. It calls the usage endpoint of the legacy Usage and Cost API, which supports Claude Console organizations and needs Admin API credentials.

```bash
curl "https://api.anthropic.com/v1/organizations/usage_report/messages?starting_at=2025-01-01T00:00:00Z&ending_at=2025-01-08T00:00:00Z&group_by[]=model&bucket_width=1d" -H "anthropic-version: 2026-10-21" -H "x-api-key: $ANTHROPIC_ADMIN_KEY"
```